**Archiving a Managed Agents thread just gives me an empty success response, right?**

No. The Claude API's beta Archive Session Thread endpoint (`POST /v1/sessions/{session_id}/threads/{thread_id}/archive`) responds with the thread itself, a `BetaManagedAgentsSessionThread` object whose `type` is `"session_thread"`. Its fields fall into a few groups:

- Identity and lineage: `id`, `session_id`, `parent_thread_id`, `workflow_run_id`
- Timestamps: `created_at`, `updated_at`, `archived_at`
- What runs on the thread: `agent`
- State and measurements: `status`, `stats`, `usage`

Plan for nulls when you parse it. `archived_at`, `parent_thread_id`, `stats`, `usage` and `workflow_run_id` can each be null.